A plant engineer attaches a crowded drawing with dozens of machines and fears one will slip through unnoticed. For a busy drawing, the daily-production-report skill in Claude for Manufacturing gives Claude a set order when building the floor view, its schematic of the plant. Claude states the count first, for example "I read 23 machines and 4 unlabeled shapes, in 5 areas", so that a missed machine gets noticed. It then gives one table per area, and past about 12 machines it takes the engineer's yes one zone at a time. Each layout holds one floor. Density follows the Dense floors rules, based on confirmed machines drawn: Full mode up to 24, Compact for 25 to 60, and By area, one schematic per zone plus a plant overview, above 60. Those cutoffs are starting values, to be tuned against real plants.